**Briefing: what the Claude Tag gateway sample withholds, and from whom**

The Claude Tag Custom Gateway sample, published in the GitHub repository anthropics/claude-tag-wif-gateway-sample, sits between agents presenting Claude Tag identity tokens and an organization's downstream services. It limits the information that reaches each party.

**From callers.** FastAPI's interactive documentation and OpenAPI routes, `/docs`, `/redoc` and `/openapi.json`, are switched off so that the gateway's route list is not published. A request is rejected if it has no token, a bad token, an unmapped agent or an unknown service, or if the downstream credential is missing, and the error response is generic with no echo of the token's contents.

**From the log.** Subjects appear in the authorization log only when they come from tokens that passed verification.

**From downstream services.** The Claude Tag token stops at the gateway, which substitutes the downstream credential in the `Authorization` header. Just three request headers are on the forwarding allowlist: `Accept`, `Accept-Language` and `Content-Type`. Trust context supplied by the caller, such as `X-Forwarded-For`, `X-Real-IP` and `Forwarded`, is held back. If forwarded, it would travel on the gateway's credentialed connection, and an authorized agent could use it to spoof its network identity to those services.

**From the config file.** The config contains no secrets. It names the environment variables that supply downstream credentials and never holds their values.

The code also contains no manual secret comparison, because every claim comparison runs through the JWT library on signature-verified data. For teams that add a shared-secret check of their own, such as an extra header, the README advises `hmac.compare_digest` in place of `==`.